**Show me the exact message order for adding an operator instruction once a tool has run.**

Assistant turn, tool results, then your `role: "system"` message. This applies to Claude models with preserved thinking, such as Claude Opus 5.5, where system messages are accepted:

```json
[
  {
    "role": "assistant",
    "content": [
      { "type": "thinking", "thinking": "", "signature": "..." },
      {
        "type": "tool_use",
        "id": "toolu_01",
        "name": "run_tests",
        "input": { "path": "tests/" }
      }
    ]
  },
  {
    "role": "user",
    "content": [
      { "type": "tool_result", "tool_use_id": "toolu_01", "content": "2 failed, 48 passed" }
    ]
  },
  {
    "role": "system",
    "content": "Plan mode is off. You can edit files."
  }
]
```

The thinking block goes back even with empty text, and `tool_use_id` matches the call's `id`. Breaking the Claude API's placement rules gets a 400 error. Leave the system message in place afterward, because deleting or rewording it invalidates later thinking.